# Code Review: A Python Rate Table for Claude 4-Series Models

This pull request adds a lookup keyed by model family, holding USD per million tokens (MTok) in the order base input, 5-minute cache write, 1-hour cache write, cache hit or refresh, output.

```python
RATES = {
    "Opus":   (15, 18.75, 30, 1.50, 75),
    "Sonnet": (3, 3.75, 6, 0.30, 15),
    "Haiku":  (1, 1.25, 2, 0.10, 5),
}
```

**Blocking: the Opus row.** These figures are correct only for Claude Opus 4.1 and Claude Opus 4. Claude Opus 4.5, 4.6, 4.7 and 4.8, and Claude Opus 5 too, cost a third as much, so the table would triple their estimates.

**Blocking: family keys.** The Sonnet tuple fits Claude Sonnet 4.6, 4.5 and 4, and the Haiku tuple fits Claude Haiku 4.5, but other versions in those families have different prices. Key by version:

```python
OPUS_4_5_TO_5 = (5, 6.25, 10, 0.50, 25)
OPUS_4_AND_4_1 = (15, 18.75, 30, 1.50, 75)
SONNET_4_TO_4_6 = (3, 3.75, 6, 0.30, 15)

RATES = {
    "Claude Opus 4.8": OPUS_4_5_TO_5,
    "Claude Opus 4.1": OPUS_4_AND_4_1,
    "Claude Sonnet 4.6": SONNET_4_TO_4_6,
    "Claude Haiku 4.5": (1, 1.25, 2, 0.10, 5),
}
```

The keys are display names for reports, not API model identifiers.

**Suggestion: record retirement.** Four models covered by these tuples are retired, each with an exception. Claude Opus 4.1 remains on Bedrock and on Claude Models on Google Cloud (Google managed). Claude Opus 4 and Claude Sonnet 4 remain on Claude Models on Google Cloud (Google managed) alone. Claude Sonnet 4.5 remains on Amazon Bedrock (bedrock-runtime). A status field would stop a listed price from being read as proof of availability.